The beta flag `compact-2026-01-12` is one of two settings that enable compaction in the Anthropic Python SDK. Compaction is the Claude API's automatic server-side summary of earlier context, triggered at 150K input tokens by default. The flag goes in `betas` on `client.beta.messages.create`, and the second setting is an edit of type `compact_20260112` inside `context_management`. Supported models are Fable / Mythos 5/5.1/5.2, Opus 4.6+ and Sonnet 4.6+.

```python
response = client.beta.messages.create(
    betas=["compact-2026-01-12"],
    model="claude-opus-5-6",
    max_tokens=16000,
    messages=messages,
    context_management={"edits": [{"type": "compact_20260112"}]},
)
```

Afterwards, append `response.content` to the history so that any `compaction` block is sent back.